Parallel workers in a multi-agent system can defeat Claude API prompt caching, which is a prefix match on exact bytes. If N workers each assemble a slightly different prompt over the same context, they write N separate cache entries and read none of each other's. When input cost dominates, two restructurings convert those writes into reads: running fewer lanes over a byte-identical shared prefix, or having one worker make N sequential passes.